Turn-scoped system messages in the Claude API (`role: "system"` with `clear_at: "next_user_message"`, beta header `mid-conversation-system-clear-at-2026-08-21`) are meant to accumulate in an agent loop. Each turn gets a fresh copy, and the earlier copies stay in the `messages` array exactly as they were. The API clears an old copy once a later user message exists. From then on the model doesn't see it, and it costs no input tokens, although it remains in the array.